Suppose a request names `claude-opus-5-6` on Claude Models on Google Cloud (Anthropic managed) and the organization behind the project hasn't been given that model. The call fails, and the way forward is to name a different model, one that the organization can reach. Missing IAM roles or a disabled Google service show up as a 403, whereas this lack of model access is reported as a 404 with the type `not_found_error`.